Compliance API session transcripts do not include tool definitions or MCP server configuration, and this holds for both local sessions (on users' machines) and remote sessions (in the cloud). Local session transcripts have two further omissions. Citation metadata on `text` blocks is not present, and the system prompt is withheld, with a marker message standing in for it.